**`--all` and `--cwd` for `claude agents --json`**

Two flags change what the Claude Code command `claude agents --json` lists. `--all` adds completed background sessions to the JSON array. `--cwd <path>` restricts the array to sessions that were started under the given directory.

```bash
claude agents --json --all
claude agents --json --cwd ../shared-lib
```

With neither flag, the command prints sessions that have a running process, plus `working` or `blocked` background sessions that have none. It is part of agent view, a research preview feature.